**Claude's ClinicalTrials.gov connector: sponsors and endpoints in one prompt**

The ClinicalTrials.gov connector in Claude handles Competitive Intelligence & Pipeline Analysis requests that join two questions: who is developing drugs for a disease, and what their trials measure. A sample prompt is:

"What companies are developing drugs for Parkinson's disease? Analyze their trial endpoints"

The first sentence asks for sponsor discovery, meaning the companies funding the trials. The second asks for endpoint analysis, meaning a look at the outcome measures. Among the connector's six tools, `search_by_sponsor` finds trials funded by specific companies or institutions, and `analyze_endpoints` compares outcome measures across trials.